**Are the "proxy settings" in the MCP tunnel stack where I put our corporate outbound proxy? I added a key of my own there and now the thing won't boot.**

No, those are two different proxies. In the Claude Enterprise MCP tunnel stack, the proxy settings (`routes`, the keys nested under `upstream`, and `log_level`) belong to `mcp-proxy`, the stack's own proxy that connects to your MCP servers. They don't configure a forward proxy such as your corporate one.

That also explains the failed start: `mcp-proxy` refuses to start if its configuration contains a key that it doesn't recognize. Remove the key you added and check the others for typos. The one field you must set is `routes`; the rest are optional.